**Can I archive sessions now and restore them later?**

*Cleaning up after a risk detection flag on a self-hosted Claude Managed Agents agent. My plan is to archive all its old sessions and bring back the ones we turn out to need.*

That plan won't work, because archiving a Managed Agents session is permanent. There is no undoing an archive, and an archived session can also lose its files.

After a fix, each existing session needs attention because it keeps the tools it started with, but archiving is only one of two options. The other is to update the session's tools. For sessions that you may still need, interrupt them if they're running and update their tools. Reserve archiving for sessions that you're finished with.